**Q: I thought Claude Design was where you make slide decks. I have a quarterly report to turn into a PowerPoint. Am I in the wrong place?**

Yes, presentations now have their own tool, Claude Slides. Claude Design covers designs, prototypes, and interactive microsites, while Claude Slides handles decks.

Your quarterly report is a suitable starting point. Claude Slides makes on-brand decks from notes, reports, or an existing conversation, and it exports them to PowerPoint or PDF.

For organizations on Team and Enterprise plans, Claude Slides has its own setting in Organization settings > Artifacts. If you're in such an organization and can't find the tool, that is the setting to ask your admin about.